Removing an organization skill in claude.ai is one way to unblock a library-marketplace plugin whose skill shares its name. The alternative leaves the organization skill in place and retries the request with an upload or version that lacks a skill by that name. The Plugins API for Claude Enterprise organizations reports this conflict as a `409` whose `error_code` is `skill_name_taken`, and it gives the name at issue in `details.skill_name`.